With the old stack stopped, a Docker Compose upgrade of self-hosted Claude Managed Agents still needs the new release built and running. The new release handles the database migration first and the server start second, and the command that launches it keeps waiting until the server is healthy. Change to the `compose` directory of the new archive, written below as `<new-directory>` and given as a full path, and use `docker compose up` with `--build -d`:

```bash
cd "<new-directory>" && docker compose up --build -d
```